Messages with the `user` role have mixed support in the OpenAI SDK compatibility layer for the Claude API. Their `content` is fully supported as a string or as array parts of type `text`. For parts of type `image_url`, the `url` sub-field is fully supported and `detail` is ignored. Parts of type `input_audio` or `file` return a 400 error. The message's `name` field is ignored.